**Kickoff worksheet: five questions before installing an MCP tunnel stack**

Fill this in before deploying an MCP tunnel on Claude Platform, the research-preview feature that connects a workspace to private Model Context Protocol servers. The tunnel stack is the pair of components (cloudflared and Anthropic's proxy) that runs in your network.

1. **Where will the stack run?** A Kubernetes cluster calls for the Anthropic Helm chart. One host, such as a VM, or a local test calls for Docker Compose. If nobody on the team has done this before, run the quickstart first: it uses Docker Compose and a sample MCP server to produce a working local tunnel ahead of production.

2. **Do you have an OIDC identity provider?** A Kubernetes cluster, cloud IAM and SPIFFE are examples. If the answer is yes, set up through programmatic access with Workload Identity Federation. If it is no, or this is only a test, use manual credentials.

3. **Which scope will the calling application's token carry?** Write it down separately from the setup token. `workspace:manage_tunnels` opens nothing in the Messages API. A federation token that calls a tunneled server needs `workspace:inference` or `workspace:developer` for the workspace where the tunnel was created.

4. **Who guards the tunnel token and the TLS private keys?** Name someone in your organization, since Anthropic does not secure them for you. An attacker with the token plus one private key could impersonate the proxy and read MCP request payloads.

5. **Who answers for what crosses the tunnel?** Your organization is accountable for all content and traffic in transit, for compliance with applicable third-party acceptable-use policies (Cloudflare's included), and for adhering to Anthropic's deployment guidance.